A product designer is sketching a savings tool and wants figures to appear as something visual inside the chat itself. He is looking for an example to study. The Claude Managed Agents × CopilotKit finance assistant, a quickstart in Anthropic's claude-quickstarts repository, does this. When its agent wants to show numbers, it renders interactive charts inline in the conversation. The charts cover payoff timelines, growth projections, budget breakdowns and scenario comparisons.

The agent is a Claude Managed Agent, meaning Anthropic hosts its loop and container, while CopilotKit renders the chat where the charts appear. With the development servers running, the designer can open http://localhost:5173 and try the README's sample question:

> If I invest $500/month at a 7% annual return, what will I have in 20 years?